A server tool error, meaning a failure in a tool that Claude runs internally on the Claude API, shows up in the tool's result block. In most cases, Claude then continues with another approach or with an explanation for the user. Nothing is required from you to report the error: unlike with client tools, you send no `tool_result` with `is_error` for it.